**Suggested plugins and plugins that users turn on themselves**

A "suggested for this directory" annotation in Claude Code marks plugins pinned in the `/plugin` Discover tab because their relevance signals match the current directory. It appeared in version 2.1.154, which also let a plugin be left for users to enable through `/plugin` or `claude plugin enable`. One condition remains: when a plugin is a dependency of an enabled plugin, it still gets enabled automatically. The declaration goes in a marketplace entry or in `plugin.json`:

```
defaultEnabled: false
```